**Q: How do I launch the full pipeline in single-cell-rna-qc, and what needs to be installed?**

In the single-cell-rna-qc skill of Anthropic's Bio-Research plugin, the complete quality control pipeline for single-cell RNA-seq data is one script that takes the input file as its argument:

```bash
python3 scripts/qc_analysis.py input.h5ad
# or for 10X Genomics .h5 files:
python3 scripts/qc_analysis.py raw_feature_bc_matrix.h5
```

The script automatically detects whether it received an AnnData `.h5ad` file or a 10X Genomics `.h5` file and loads it accordingly. Six packages are required: anndata, scanpy, scipy, matplotlib, seaborn and numpy.